Before pointing Claude Code at Microsoft Foundry, check two things in Azure: that your subscription can access Microsoft Foundry, and that your role-based access control (RBAC) permissions let you create Foundry resources and deployments. Then ask how you will get credentials. If you already have some way to obtain them, you can skip installing anything further for that purpose. Only if you have no such mechanism do you need to install and configure the Azure CLI.